An esports statistics site is moving from AWS to Google Cloud. Its match-recap agent revises drafts until they pass a grading checklist, and the migration sheet has blank cells for "available after move?" and "what is left behind?"

The feature is outcomes in Claude Managed Agents, where an agent iterates against a rubric. It is in beta, under the beta header `managed-agents-2026-04-01`, on three platforms: the Claude API, Claude Platform on AWS, and Claude Models on Google Cloud (Anthropic managed). The Google Cloud destination is covered in that Anthropic-managed form.

For the second cell, sessions are stateful resources, and their transcripts persist until you delete them, so old recap sessions need deliberate cleanup. The feature is not eligible for zero data retention (ZDR), with one exception: self-hosted Managed Agents under Legacy ZDR.